Creating, polling, canceling, archiving or listing Claude's memory-curation jobs all go through dream endpoints in Claude Managed Agents, and access to those endpoints depends on one particular beta header. A developer who builds requests by hand and reuses only the session header, `managed-agents-2026-04-01`, has not enabled the feature. What is missing from such a request is `dreaming-2026-04-21`. Dreams, which rebuild a memory store from earlier sessions, are in research preview on the Claude API.